**Q: Honestly, giving an AI my entire desktop makes me nervous. Is it all or nothing?**

It isn't. In Claude Desktop you can grant Claude access to a single folder, so begin with just Downloads or Documents. Claude reaches only the folders you have connected, with the permissions you have set, so the rest of your files stay outside the task. Watch how it sorts that one area and read the summary it gives you. If you like the result, you can expand access later, including to the full desktop.